`stop_reason: "pause_turn"` asks for one specific action from an application using server tools in the Claude API: send the conversation again. The new request must contain the paused response along with the earlier messages. Claude then resumes from the point at which it stopped. The value appears when the loop that Anthropic runs for tools such as `web_search` or `code_execution` reaches its iteration limit, and it signals that the work is incomplete and can be continued.